**Renewing after losing an MCP tunnel's local data**

Two problems can coincide on a Docker Compose host running an MCP tunnel for Claude Enterprise: the server certificate has expired or failed to renew, and the install's data directory is entirely gone. Docker may signal the second with `bind source path does not exist`. Deal with the missing directory first, and only then turn to the certificate. The directory to create again is `data/`.